**`name` in the `only.tools` and `except.tools` lists**

`name` is the required string in every entry of the `only.tools` and `except.tools` lists under `web_fetch.url_sources.server_tool_results`, in the Anthropic Terraform provider's `anthropic_beta_bedrock_agent` resource. Those lists include or leave out tools whose results contribute URLs that may be fetched, and `name` identifies the tool. It is compared exactly, so upper and lower case letters are different.

```terraform
server_tool_results = {
  except = { tools = [{ name = "web_fetch" }] }
}
```